An `apiKeyHelper` is the command Claude Code runs to fetch a credential for an LLM gateway, the proxy an organization runs between Claude Code and the model provider. Claude Code sends the value it prints in two headers, `Authorization` and `x-api-key`. The helper therefore works whichever of those headers your gateway reads.